Suppose a developer reuses the 2,048-token output limit from ordinary chat turns when asking Claude Opus 5.6 to condense a conversation. That model's summaries run long, any thinking done beforehand counts toward the same cap, and a call that runs into the cap delivers no summary. The setting to raise is `max_tokens` on the on-demand compaction request, the Claude API beta call (header `compact-2026-09-04`) that returns a summary in place of a reply. For Claude Opus 5.6 the floor is 16,000, rising to 64,000 with a streamed response when the effort level is `xhigh` or `max`.